**Q: Confluence or Notion inside Claude: real editor or just a preview?**

It's the real editor. Under the interactive connector update that Anthropic announced on November 10, 2026, a connected tool that supports the feature opens in full next to your Claude conversation. For tools like Confluence or Notion, that means the full editor, signed into your own account, rather than a limited preview. You can work in the tool yourself, and when you need more room you can hide the chat or go full screen.